**What will Claude Opus 5.5 cost me, and is there a cheaper way to run bulk jobs?**

*Budgeting a big summarization run: about 10 million tokens in, 1 million out. Ballpark?*

Base pricing for Claude Opus 5.5 is $4 per million input tokens and $20 per million output tokens (written $4 / MTok and $20 / MTok). At those rates, 10 million input tokens cost $40 and 1 million output tokens cost $20, so the run comes to $60.

The Batch API takes 50% off both input and output. That makes the effective Claude Opus 5.5 rates $2 and $10 per million tokens, and the same job costs $30 when submitted as batch requests.